Besides asking in a chat, you can begin a shared board with Claude by choosing the tile labeled "Whiteboard" in the Artifacts tab. With the new look, the path to that tile is "Library," then "New," then "More." After selecting it, explain the topic you want to think through, or speak it into the chat box by dictation and send it. This tile is the Artifacts entry point to Claude Whiteboards, a beta feature.